**Q: Is Claude's Close CRM connection just a lookup tool? I assumed it only answers questions.**

It does more than answer questions. The Close MCP server, listed in the Claude marketplace and built on the Model Context Protocol (MCP), enables Claude to do three things: answer questions, summarize information and perform actions in Close. For example, you might ask Claude about a lead, ask for a summary of opportunities, or have it create a new lead. That last case involves writing data, which is optional and set during setup, where you can allow only safe writes (such as creating a lead) or full writes (such as editing or deleting).